**I'm calling `client.messages.stream` in the Anthropic Python SDK. What has to change before I can use a task budget?**

Three things. Move to the beta namespace, `client.beta.messages` (for example `client.beta.messages.stream`). Pass the beta header as `betas=["task-budgets-2026-03-13"]`. Then nest `task_budget` inside `output_config`. A task budget is an advisory token allowance for Claude's whole agentic loop, and because the feature is in beta, the header is required.

```python
client = anthropic.Anthropic()

with client.beta.messages.stream(
    model="claude-opus-5-6",
    max_tokens=128000,
    output_config={"task_budget": {"type": "tokens", "total": 64000}},
    messages=[{"role": "user", "content": "Find flaky tests and suggest fixes."}],
    betas=["task-budgets-2026-03-13"],
) as stream:
    response = stream.get_final_message()
```

Without the SDK, the same placement applies: `task_budget` belongs in `output_config`, and the request carries the `task-budgets-2026-03-13` beta header.